**Q: I assumed Claude's prompt cache matches on similar content, or caches each message separately. So a tiny edit near the top of my request shouldn't matter, right?**

It does matter. The Claude API prompt cache is a byte-exact prefix match. It isn't fuzzy, and later content can't be reused once something earlier differs.

The request is compared in a fixed order: tools first, then the system prompt, then messages. A change at any point invalidates everything after that point. Alter a tool definition and the system prompt and messages behind it are affected too. Alter the system prompt and the whole conversation that follows is affected.

The invalidated part is then written to the cache again instead of read, which costs 1.25x the input price for the 5-minute cache.